`Skill` is the Claude Code tool that executes a skill, which is a reusable prompt-based workflow. Writing a skill adds no new tool entry, because skills run through this existing tool. It can ask for your approval before running a skill that sets `allowed-tools`, `disallowed-tools`, or `hooks`, and also before running a skill that comes from an MCP server. Permission rules for it match skill names, as in `Skill(deploy *)`.